**Can Claude Code teach me while it builds, instead of writing everything itself?**

*I'm fairly new to programming. Claude Code finishes my tasks fine, but I'm not getting any practice. Is there a mode for that?*

Switch to the built-in Learning output style. An output style is a set of instructions that shapes Claude's role, tone, and format for a whole session. Learning gives you the same `Insight` blocks as the Explanatory style, which are short notes on why Claude chose what it did, and it also asks you to write part of the code. Claude still does the routine implementation. Where a piece involves a real design decision, such as error handling, a data structure, or business logic with several valid approaches, it leaves a few lines for you.